A language-learning app on Claude Platform on AWS has two parts: a live tutoring chat built on the Messages API and a homework-review agent built on Managed Agents. Both need to switch to "reply only in Spanish" when a learner levels up partway through a session, and the developer wonders whether two different models are required.

One model can serve both. Mid-conversation system messages, which add operator instructions partway through a conversation, are available on Claude Platform on AWS in both the Messages API and Managed Agents, and the supported models are identical for the two. Claude Sonnet 5.6 is one example.

Only the mechanism differs. In the Messages API, append a message with `role` `"system"` to `messages` where the instruction starts to apply. In Managed Agents, send a `system.message` event, which applies to that turn and all later turns. The agent's own `system` field cannot change during a session.